Production code, not just experiments, was where 86% of organizations had put AI coding agents to use. Adoption stood at 91% among enterprises and 83% among small and mid-sized businesses, so the larger companies were ahead. Counting any AI help with coding, the share was above 9 in 10 organizations. Anthropic reported these numbers in the 2026 State of AI Agents Report.